**How to find and book a tradesperson with the Checkatrade plugin for Claude**

The Checkatrade plugin brings UK tradespeople into a conversation with Claude. These are the steps, as its marketplace listing describes them.

1. **Supply a location.** Give Claude a valid UK postcode. You do not need an account, and there is no sign-up or login to complete.

2. **Explain the job.** Say what needs doing in plain English. The postcode and this description are all that is needed to begin.

3. **Read the results.** Claude returns local tradespeople in ranked order. The results carry star ratings, review counts, Checkatrade badges, contact numbers and direct links to profiles.

4. **Compare and make contact.** Weigh the trades against each other using that information, then get in touch with the one you prefer. The contact numbers and profile links are in the results.

5. **Book at a fixed price where that is on offer.** For common, straightforward jobs, Claude can also show options from Checkatrade Express, the name given to the fixed-price jobs. If you choose one, Claude can take you through the booking from start to finish. It collects your details, gathers the time slots that suit you, and then hands you off to secure payment.

Step 5 applies only to those common, straightforward jobs. For other work, you use the ranked results to reach a tradesperson.